A quick preflight check or a debugging pass on a macOS app that embeds Zoom meetings through the Zoom Meeting SDK is supported by a checklist in the Zoom plugin for Claude, described as taking 5 minutes. The checklist is RUNBOOK.md, and it is the single entry in the Operations part of the zoom-meeting-sdk-macos skill's SKILL.md:

```markdown
- [RUNBOOK.md](RUNBOOK.md) - 5-minute preflight and debugging checklist.
```